**The Memory row on a project's page**

The **Memory** row on a project's page in Claude Desktop on third-party (3P) lets users review that project's memory files, the notes Claude keeps for it. Clicking a file opens it for reading. Right-clicking a file and selecting **Copy path** gives its location on the device. Editing or deleting the project's notes happens elsewhere, on the **Claude's memory** page in **Settings**.